**Completion executor: three jobs, three exceptions**

A completion executor belongs to every Anthropic Java SDK client. It starts async requests, processes their responses, and, when a call completes, runs callbacks chained onto the call's future with methods such as `thenApply`. Three kinds of code run elsewhere. A callback attached after the future has already completed runs on the thread that attaches it. Methods ending in `Async`, like `thenApplyAsync`, bypass the completion executor. Handlers for async streams run on the `streamHandlerExecutor`.